Birdwatchers type their field notes into an iPhone app, and its solo developer wants Claude to turn those notes into neat log entries. He has been keeping a small relay server alive only so that the phone has something to send its requests through.

App Attest on Claude Platform is meant for this case. It lets an iOS or macOS app call Claude straight from the device. The app receives a short-lived access token for one workspace in the organization, so there is no key to create, copy, or rotate.

Using App Attest involves registering the app. Two limits matter when he plans the change. The method is for iOS and macOS apps, and its token reaches Messages and token counting in that one workspace.